**After I turned on the marketplace allowlist in Claude Code, everyone's skills-directory plugins disappeared. What happened?**

Your allowlist is probably missing one entry. When an administrator sets `strictKnownMarketplaces`, the allowlist of plugin marketplace sources, without `{"source": "skills-dir"}`, skills-directory plugins stop loading. Adding that object to the array allows them again. Despite its form, `skills-dir` isn't a real source that Claude Code fetches from, and it's valid only in `strictKnownMarketplaces` and `blockedMarketplaces`.

If the entry is already there, check `strictPluginOnlyCustomization`. Locking any customization type with that setting stops skills-directory plugins from loading whether or not the `skills-dir` entry is present.